**Do I have to write the JavaScript for a Claude Code dynamic workflow myself?**

You don't. Claude writes the script that orchestrates the subagents, and there are two ways to have it do so. The first is per task: ask for a workflow in your prompt, either in your own words or by including the keyword `ultracode`. The second covers the session: set `/effort ultracode`, and Claude plans a workflow for every substantive task from then on.

Workflow commands that already exist need no new script. You can run the bundled `/deep-research` or a workflow that you saved earlier. Dynamic workflows are available on all paid plans, with Anthropic API access, and on Amazon Bedrock, Google Cloud's Agent Platform, and Microsoft Foundry. On Pro, enable them from the Dynamic workflows row in `/config`.